The joint audit runs in the gap inventory step of Anthropic's Claude Code Migration Kit once every site has a row. Adversarial agents read the gap inventory and the rulebook together and look for contradictions, such as a row the rules would translate wrong or a rule that no row exercises. Every conflict has to name the rule, the row and the concrete translation that goes wrong. Confirmed fixes are applied on the inventory side, while rulebook changes are queued for the human and not applied.